Featuring a sold-out item in a social post leads to complaints from customers, so stock levels are checked before a Shopify product is chosen for promotion. Two groups are passed over: products with no stock, and products with so little inventory that it would not last if the post succeeded. Claude is directed to make this call from Shopify's `variants[].inventory_quantity` field, under the social-content-engine skill of Anthropic's small-business plugin.